**Q: Am I right that if a new srt release makes fewer Windows profile folders readable, my existing grant shrinks automatically?**

Yes. In Anthropic Sandbox Runtime on Windows (alpha), the profile grant is the recorded read access to your per-user tool directories. When it was made with an older list on the same profile, or its own run was cut short, `initialize()` runs it again before the session starts, as you and without a prompt. It removes entries that left the list, what they handed down to everything beneath them, and any empty directories the grant created for them.

This never applies to a list that widens what is readable, a grant made for another profile, a removal that was cut short, or a record newer than the release. Those reject with `profile_grant_outdated`.